**Finding the new value of a workspace rate limit**

Whether a workspace rate limit was just created or an existing one was changed, the Claude Compliance API records the new number in a field called `value`. The same entry gives the affected model group in `model_group`, the limiter in `limiter_type` and the workspace in `workspace_id`. One activity type, `platform_workspace_rate_limit_updated`, serves both cases, so a single filter retrieves them:

```
GET /v1/compliance/activities?activity_types[]=platform_workspace_rate_limit_updated
```